**The custom connector dialog for a tunneled server**

The custom connector dialog in claude.ai is where an Owner adds an MCP server from a Claude Enterprise MCP tunnel. It opens from **Organization settings > Connectors** with **Add** or **Add connector**, followed by the custom connector option and, if a type is requested, **Web**. The Owner enters the URL, name, and authentication settings, keeps **Tunnel OAuth configuration** off in this standard flow, and clicks **Add**. Supply the connector URL, the authentication settings to choose, and any OAuth client ID in advance. A tool call through the tunnel then confirms the route.